**Leftover state: why a second sign-up test rarely looks like the first**

Sign-up from a connector, a beta feature of signing in with Claude, is meant for newcomers: a person adds a connector from its listing, and Claude offers **Continue with Claude**. An earlier attempt leaves traces in three places, and each one distorts a retest.

The first place is Claude. Someone who has the connector and has completed sign-in to your product gets no dialog box until they remove the connector and add it again. A failed connection can leave the button reading **Reconnect** or **Re-authorize**, and the dialog box stays hidden then too.

The second is your product's user database. A listing test calls for a Free, Pro, Max, or Ultra account with neither the connector nor an account in your product.

The third is the browser. While it's logged in to your product, your server might jump to its permission screen whichever option the person picks, so both options in the dialog box seem the same. This is the first cause to rule out for that symptom. Next comes an authorization URL with its own `idp_hint` value, which keeps Claude from adding `idp_hint=claude` and should be reported to Anthropic support. Last comes server code that ignores `idp_hint`.

A full reset has one action per place: remove the connector from Claude, delete the test account in your product, and log out. Then add the connector from the listing, click **Continue with Claude**, and complete the connection, expecting the same pages as on the connector's test page. Should the test fail, have Anthropic support turn off the dialog box until the cause is fixed.